A cover that makes people swipe, a single point on each slide, a summary worth saving and one ask: that is the structure a Claude plugin skill uses when it plans and builds an Instagram carousel. Every slide's crop gets checked in Saypage's post preview ahead of publishing. The Saypage plugin's marketplace listing gives this description for the skill named carousel-post.